# Five misconceptions about Claude's computer use tool

The computer use tool lets Claude control a desktop through screenshots, mouse and keyboard. These beliefs about it lead to wrong plans.

**"Anthropic stores the screenshots."** The tool is client-side. Screenshots and files are captured and stored in the developer's own environment, not by Anthropic. The tool is eligible for zero data retention (ZDR), although restrictions apply to Covered Models.

**"It can be switched on in Claude Managed Agents."** At present it cannot. Claude Managed Agents does not currently offer the computer use tool.

**"Every supported model can use `computer_toolset_20260801`."** Four models are limited to an earlier version. On Claude Opus 4.7, Claude Opus 4.6, Claude Sonnet 4.6 and Claude Opus 4.5, the only route to computer use is `computer_20251124`, and requests with that version need a beta header.

**"The classifiers make other safeguards unnecessary."** Prompt injection means instructions planted in content, such as a webpage or an image, that compete with the developer's instructions. Classifiers automatically scan the tool's results, screenshots among them, for such attempts. On a match they steer the model to verify that the developer really issued the instruction before it acts. This is an extra layer of defense. A minimally privileged virtual machine or container, withheld credentials, a domain allowlist and human confirmation of consequential steps all remain important.

**"The classifiers are mandatory."** They run automatically, but opting out is possible. The protection isn't ideal for every use case; a workflow without a human in the loop is one example. A developer who wants the classifiers turned off asks Anthropic support at https://support.claude.com/en/.